# How to read a web search tool result in the Claude API (beta)

The content of a web search tool result block in the beta Messages API of the Claude API has the type `BetaWebSearchToolResultBlockContent`, which takes one of two shapes. These steps handle both.

**1. Check the shape.** The content is either an error object, `BetaWebSearchToolResultErrorObject`, or an array of `BetaWebSearchResultBlock` results. Branch on this before reading any result fields.

**2. For an array, read each result.** A `BetaWebSearchResultBlock` carries `type: "web_search_result"` and four more fields. The `title`, `url` and `encrypted_content` fields are strings, while `page_age` is a string or null, so the code has to accept a null there. With placeholder values, a result looks like this:

```json
{
  "type": "web_search_result",
  "encrypted_content": "...",
  "page_age": null,
  "title": "...",
  "url": "..."
}
```

**3. For an error, cover all six codes.** The type `BetaWebSearchToolResultErrorCode` has these values:

- `invalid_tool_input`
- `unavailable`
- `max_uses_exceeded`
- `too_many_requests`
- `query_too_long`
- `request_too_large`

**4. When supplying a result as input, use the input version.** `BetaWebSearchResultBlockParam` has the same fields as the result block. The difference is `page_age`, which is optional in the input version: it can be a string, it can be null, or it can be left out. The `type`, `encrypted_content`, `title` and `url` fields are not marked optional.